# Dialogue: why image tokens rose after a model switch

*Two engineers review usage after moving a video-still tagger from Claude Haiku 4.5 to Claude Opus 5.6 on the Claude API.*

**Priya:** The stills are the same 3840x2160 files, yet input tokens per image tripled.

**Tomas:** An image is measured in visual tokens, one for each 28×28-pixel patch, so the count is `⌈width / 28⌉ × ⌈height / 28⌉` after any downscaling. Claude Haiku 4.5 is on the standard tier, which shrank those stills to 1456x819 px, or 1,560 tokens. Claude Opus 5.6 is on the high-resolution tier and keeps 2576x1449 px, which is 92 × 52 = 4,784 tokens.

**Priya:** What does that come to in dollars?

**Tomas:** Multiply tokens by the model's input price. At $4 USD per million input tokens, 1,000 of those stills cost about $19.14 USD on Claude Opus 5.6.

**Priya:** Would 1920x1080 exports help?

**Tomas:** Yes. The high-resolution tier leaves that size alone at 2,691 tokens. The standard tier would still have reduced it to 1456x819 px and 1,560 tokens. Smaller is cheaper again: 1000x1000 px is 1,296 tokens on both tiers, about $5.18 USD per thousand on Claude Opus 5.6 and about $1.30 USD on Claude Haiku 4.5 at $1 per million.

**Priya:** Do we lose anything by downsampling?

**Tomas:** The extra fidelity, up to roughly three times the tokens, is meant for computer use, screenshot understanding and dense documents. Our scene tags need none of those. Resizing before upload also minimizes latency.